**`memory_version_id` in `anthropic_beta_memory`**

`memory_version_id` is a read-only String attribute of the `anthropic_beta_memory` data source in the Anthropic Terraform provider. It gives the ID, in the form `memver_...`, of the memory version that holds the memory's current content. Memory versions carry no flag marking the latest one, so the way to identify it is to compare each version's ID with this attribute.